**`failIfUnavailable` set to `false` on native Windows**

`sandbox.failIfUnavailable`, when changed to `false` or removed from a Claude Code Bash sandboxing policy, lets Claude Code start on native Windows, though it can't sandbox commands there. Bash tool commands then run unsandboxed. If the policy also sets `sandbox.allowUnsandboxedCommands` to `false`, PowerShell tool commands don't run, except for some excluded commands. On most computers without Git for Windows, PowerShell is the only shell Claude has.